After granting one command access to an extra host, a developer of an internal automation tool printed the sandbox's settings to confirm the change and found no trace of the host. He assumed the grant had failed.

The grant can be working. In Anthropic Sandbox Runtime (srt), an entry added for a single invocation with `registerCommandNetworkLists` never enters the `network.*` configuration, so `getConfig()` and `getNetworkRestrictionConfig()` do not show it. The default `injectHosts` scope of a masked credential, which is `network.allowedDomains`, does not grow either.

The extra host gets no shortcut when it is dialed. It still goes through the resolved-address check, in which srt's proxy resolves the hostname once and drops addresses in a denied set. An IP literal placed in a per-command list adds no exemption in that check.